**Sharing ready-made messages from an MCP server**

A developer building a Model Context Protocol (MCP) server may want to give connected clients a prepared set of messages to send to an AI model, for example instructions for formatting a document. That set can include both user messages and assistant messages. MCP's feature for defining such messages on the server, so that clients are able to request and use them, is called a prompt.